A ten-minute timer is how a cheese importer's PHP worker decides that its agent has finished translating product labels. Short jobs hold the worker for no reason, and long ones are cut off. The developer would prefer to stop on a real signal.

Claude Managed Agents sends status events on the session's stream, and a loop written with the PHP SDK (`beta` namespace) ends on two of them:

```php
foreach ($stream as $event) { // $stream comes from streamStream()
    // handle messages, errors and paused tool calls here
    if ($event->type === 'session.status_idle' && $event->stopReason->type !== 'requires_action') {
        break;
    }
    if ($event->type === 'session.status_terminated') {
        break;
    }
}
$stream->close();
```

The idle check inspects the stop reason because `requires_action` means the session is waiting on the client and streaming must continue. The `session.status_terminated` check needs no stop reason; the event type is enough. After either exit, `$stream->close()` closes the stream.